Writing a failed call's message to a log file is a sound use of it, and so is reading it while tracking down a bug. Matching its wording to decide what the application does next is not. This guidance applies to OpenAI SDK code pointed at the Claude API, where the compatibility layer keeps the error format consistent with the OpenAI API but produces detailed error messages that are not equivalent to the ones OpenAI sends.